A marketing agency runs a Python slogan generator and has been given a Claude API key that is not tied to any single workspace. The generator's requests belong to one particular workspace, and the developer needs a way to say which without touching every call site.

On Claude Platform, the `anthropic-workspace-id` header does this job for a key that is not scoped to one workspace. Its value is the workspace ID, which has the form `wrkspc_...`. The Anthropic Python SDK takes it through the `default_headers` argument when the client is constructed:

```python
import anthropic

client = anthropic.Anthropic(
    default_headers={"anthropic-workspace-id": "wrkspc_..."}
)
```

The developer replaces `wrkspc_...` with the real ID. Because the header is configured on the client, the existing `client.messages.create(...)` calls in the slogan generator stay as they are.